Kofi builds a small dashboard of plugin releases and wants an "uploaded by" column without asking people to type their names.

The Plugins API supplies this in the version object that Create Plugin Version (`POST /v1/organizations/plugins/{plugin_id}/versions`) returns. Its `created_by` field says who uploaded the version. A sample response shows:

```json
"created_by": {
  "email_address": "user@example.com",
  "type": "user_actor",
  "user_id": "user_01WxYzAbCdEfGhJkMnPqRsTu"
}
```

In this sample, `type` is `user_actor`, the `user_id` begins with `user_`, and `email_address` gives Kofi a readable value for his column. The field is null when the uploader was not recorded, so the dashboard needs a placeholder for that case.

Kofi's company is on Claude Enterprise, which the Plugins API requires. It is not available to Claude Platform (Claude Console) organizations or to organizations with HIPAA readiness enabled.